An executive assistant logs follow-up reminders and meetings for a busy account manager. Each one should attach both to the person involved and to the deal being discussed, and she keeps mixing up the two link fields.

On a Salesforce `Task`, the split is simple: `WhoId` refers to a Lead or Contact, and `WhatId` refers to any object. The person goes in `WhoId` and the deal goes in `WhatId`. The salesforce-api skill reference in Anthropic's claude-tag-plugins repository lists the other common Task fields as `Subject`, `Status`, `Priority`, `ActivityDate`, `OwnerId` and `Description`.

```
POST /services/data/v66.0/sobjects/Task
{"Subject": "Send pricing", "WhoId": "<Contact Id>", "WhatId": "<Opportunity Id>"}
```

For meetings she turns to the `Event` object. It also has `WhoId`, `WhatId` and `OwnerId`, along with `Subject`, `StartDateTime`, `EndDateTime` and `Location`.